An engineering manager at a robotics firm keeps a deployed file of blocked commands, blocked models and scripts that run automatically. The firmware team needs stricter rules than the web team, and she wants one central place for all of it.

The Enterprise Admin Console holds these Claude Code settings in the JSON on its **Claude Code** page. She copies in restrictions such as `permissions.deny`, `permissions.ask`, `deniedModels`, `deniedMcpServers`, and `sandbox.filesystem.denyRead`. Hooks and `statusLine` go there too.

That JSON applies to every developer, so the firmware team's extra rules belong in a group's policy.

Hooks and the status line deserve review: both run commands on the developer's computer, and Claude Code doesn't ask the developer first. Values already saved for them apply as soon as a developer has Claude Code 2.1.336 or later.